While reviewing a pull request, a DevOps contractor asks whether one Terraform lookup can send extra beta header values of its own, on top of whatever the whole provider already sends. For the `anthropic_beta_plugin_marketplace` data source in the Anthropic Terraform provider (public beta), the answer is the optional `betas` argument. It is a list of strings, and its values go into the `anthropic-beta` header in addition to the values in the provider's own `betas` setting. The data source's list adds to the provider's list and does not replace it.

```hcl
data "anthropic_beta_plugin_marketplace" "team" {
  marketplace_id = var.marketplace_id
  betas          = var.extra_betas
}
```

This data source, which reads one plugin marketplace, has just two optional arguments: `betas` and `organization_id`. The required `marketplace_id` is the only other input.